Rohan Mirchandani, Senior AI Engineer at Optiver, commented on Claude Opus 5.5 handling the timestamp-rounding pitfall in Optiver's market-data evaluation: "We knew that it was a specific item that no prior model had picked up on during any eval, so it was interesting and exciting to see a model find it and handle it correctly." The pitfall was one of the last things models consistently failed in that analysis eval, so the benchmark came near saturation. Optiver planned to build a harder eval in the same domain.